**Q: Claude Code went down the wrong path a few turns ago and changed several files. How do I see what it changed, and can I go back?**

Two commands cover this. Start with `/diff`, which opens an interactive viewer of your uncommitted changes and of per-turn diffs. The per-turn view helps you find the turn where the work went wrong.

Then use `/rewind` to roll back to an earlier checkpoint. It can roll back the conversation, your code, or both. That means you can undo the file changes together with the discussion that produced them, or take back just one of the two. Pressing Esc twice also opens the rewind/checkpoint menu, although shortcuts vary slightly by terminal and IDE.